When a developer adds a second company's server to an application built on the Claude API, the setup directions for the first server should not be assumed to apply. The right directions come from the company that deployed the new server. This is because connection instructions for remote MCP servers, the third-party servers reached through Anthropic's MCP connector API, are specific to each server and supplied by its provider.